Even with its schedule paused, a Claude Managed Agents (beta) scheduled deployment can start a session right away when asked. This is how to confirm that a deployment works before depending on its cron expression. The attempt appears among the deployment's run records, and its `trigger_context.type` is `"manual"` where a cron-triggered run shows `"schedule"`. Such an on-demand execution is a manual run, triggered through the `run` endpoint. In the Python SDK, for an existing `deployment`:

```python
run = client.beta.deployments.run(deployment.id)
```